Is the copy on your systems still current? A Claude Platform company that matches customers for zero data retention (ZDR) answers this by comparing two IDs: the one it stored with its file and the one Anthropic returns now. Getting the current ID means repeating the opening request of the eligibility list's API download. When the two differ, the company fetches the newer file and applies it to end customers whose user profiles carry no eligibility mark yet.